**Where "How do you want to sign in?" is triggered**

Claude's **How do you want to sign in?** dialog box belongs to the beta option that lets people sign in to an MCP connector with their Claude account. On supported plans and apps, it appears when a person adds the connector from places such as the connector's listing in the Connectors Directory, a connector suggestion in a chat, in Cowork, or on the **Code** tab, or a plugin that includes the listing's server address.